Claude for Outlook is the Claude add-in for a user's Outlook inbox and calendar. It is one of four Claude add-ins for Microsoft 365 and is installed from the Microsoft Marketplace. According to Anthropic's Claude changelog, the add-in is out of public beta and generally available on all paid plans, and it can triage unread mail, summarize long threads and draft replies.